**We're sizing budgets for multi-thread Managed Agents sessions. What's the worst-case overshoot?**

For model spend, the overrun in Claude Managed Agents (beta) is at most the cost of one model request for each thread. Two other things can add to that. The tool calls contained in that last response still execute, and their web searches and running time count toward list cost, the list-rate total that the budget is measured against.

Think of the budget as a limit on starting new work, not as an exact point where spending halts. Set `max_list_cost` low enough that one more request per thread, plus the resulting tool activity, still fits what you're prepared to spend.